Six months into a job at an architecture practice, Tomasz speaks in first names, project nicknames and abbreviations. He wonders where an assistant would keep all of that if he taught it.

In Anthropic's productivity plugin, part of the knowledge-work-plugins repository, the answer is workplace memory, a two-tier system that teaches Claude the user's shorthand, people, projects and terminology. The plugin's `memory-management` skill implements the two tiers. The file CLAUDE.md serves as working memory, and a directory named memory/ serves as deep storage.

Tomasz does not have to create these himself. In the README's example workflow, the `/start` command creates both CLAUDE.md and the memory/ directory, then asks about the user's role, team and current priorities to seed memory.